**Linked our GCP project while only on the Google-managed Claude offering. Added the Anthropic-managed one last week. New link needed?**

No second link, but you should refresh the existing one. A linked Google Cloud project covers Claude Models on Google Cloud in both forms, Anthropic managed and Google managed. Because the Anthropic managed form came after the link, open the project on the Verification Portal's **Linked accounts** page and click **Refresh**. That verifies the project again and links its new Claude Platform organization to your Anthropic organization.

You can't reverse that organization link yourself, so check for reasons to wait first, as you would before linking any account. The button appears only on AWS accounts and Google Cloud projects linked through the standard "Link a cloud account" steps.